**Handover notes for an internal automation agent on Claude Platform**

I am moving to another team, and these notes describe the state in which I leave the agent.

**Upgrades still to do.** Our screen-control code uses `computer_20251124`. Anthropic documents migration steps from that version to the Computer Use toolset `computer_toolset_20260801`, and I have not started them. The code that manages our Agent Skills still references `skills-2025-10-02`, from which the Skills API has its own documented migration. Schedule the two as separate jobs.

**Skills.** The API path is `/v1/skills`. An Agent Skill has a folder structure and uses the `SKILL.md` format, and its loading behavior is defined by the platform. When a colleague reported last month that a skill seemed to be ignored, I checked those three aspects in turn, and I suggest the same routine.

**Shell and file editing.** We use the Bash tool and the Text Editor tool. Each comes with a schema and a reference implementation, and I compared our handlers with both. The Text Editor tool is organized as a set of commands, so confirm that any change to our handler still covers them. The Bash tool carries security considerations. Read them before you widen what the agent may run.

**Memory.** A branch holds my prototype of the Memory tool. That tool is driven by commands and works on a directory structure. I wrote the prototype quickly, and it should be reworked to follow one of the documented implementation patterns before it merges.

**Suggested order.** Review the Bash handler first, then take the two migrations, and leave the Memory prototype for last, because nothing in production depends on it yet.